To build tool arguments, a household-budget app glues streamed JSON fragments into a buffer and parses it when the stream goes quiet. Claude Opus 5.6 uses the tool to write monthly CSV files, and the buffer code keeps growing.

It can be deleted. The Anthropic Python SDK assembles tool inputs, and a manual streaming loop runs tools from the completed message that `stream.get_final_message()` returns. Call it inside the `with` block, after iterating the events:

```python
with client.messages.stream(
    model="claude-opus-5-6",
    max_tokens=64000,
    tools=tools,
    messages=messages,
) as stream:
    for event in stream:
        if event.type == "input_json":
            print(event.partial_json, end="", flush=True)
    response = stream.get_final_message()

tool_uses = [b for b in response.content if b.type == "tool_use"]
```

Each `tool_use` block is one call, with `block.id`, `block.name` and `block.input`. An assembled input may still be truncated or mistyped under eager input streaming, so check `response.stop_reason` and validate `block.input` before using it.